To stay safe, a ski-resort review aggregator counts a job's threads and asks the agent to stop when the count nears 1,000. The guard watches the wrong number.

In Claude Managed Agents, dynamic workflows (beta, header `managed-agents-2026-04-01`) let an agent write a workflow, a program that starts many agents, and the server executes it as a workflow run. The 1,000 limit applies to the agents that the workflow starts over the run's whole life. Threads are where those agents work, and the two counts can differ: when an agent fails, the server can run it again on a new thread. A run within the limit might therefore have more than 1,000 threads.

The real signal is the run ending with `thread_limit_error`, which happens when the workflow asks for more than 1,000 agents and the server declines to start another.